**Screen reader support in the Claude Code VS Code extension, version 2.1.336**

Screen reader support in Claude Code's VS Code extension was improved twice over in version 2.1.336, released December 3, 2026. In VoiceOver, the announcement "Ready for your input." stopped cutting off Claude's last reply. Separately, the extension's new look stopped saying an agent's state two times.